After a client intake, a plaintiff's attorney asks Claude to work out what claims the client might bring and to find every case discussing similar facts. The `cocounsel-legal:deep-research` skill in the CoCounsel Legal plugin marks both requests as the wrong fit for Westlaw Deep Research and directs them to other Westlaw tools.

Identifying potential causes of action goes to Claims Explorer on Westlaw. An exhaustive review of fact patterns, the kind of request that begins "Find all cases discussing...", goes to Precision Research on Westlaw. A related category, obtaining an exhaustive list of results, has two suggested routes: Boolean search or Precision Research on Westlaw. Under the skill, Claude would briefly explain the mismatch and suggest Claims Explorer for the possible claims and Precision Research for the case sweep.